"Shouldn't we add a column showing whether the two groups differ significantly at enrollment?" a junior investigator asks while reviewing a draft protocol for a randomized device study. The draft was produced with Anthropic's clinical-trial-protocol skill, a Claude Code skill that generates preliminary protocols, and the column was left out on purpose.

The skill's Step 4 reference specifies that baseline comparisons between treatment arms are descriptive only. No statistical testing is done between arms, and no p-values are presented in the baseline table. Its stated rationale is that randomization ensures balance, so hypothesis testing at baseline is inappropriate. The table in Section 9.4.5 therefore reports only descriptive figures, such as mean ± SD, median (range) and n (%), for the Intervention Arm, the Control Arm and the Total.